**Q: I'm finished with my Admin API work and ran `unset ANTHROPIC_AUTH_TOKEN`. That's the whole cleanup, I believe?**

It is the first of three steps after using an interactive `org:admin` token from Anthropic's `ant` CLI.

Next, switch profiles with `ant profile activate`, naming the profile that `ant profile list` marked `*` before your admin login. If none was marked, or `admin` was, pick another profile. When you have no other profile, log out instead, knowing that this removes every profile and credential:

```bash
env -u ANTHROPIC_BASE_URL ant auth logout --all
```

Last, if you unset `ANTHROPIC_BASE_URL` before exporting the token, set it again or close the shell. Until you do, calls from that shell skip the proxy or gateway the variable named.